Upgrade night is coming for a warehouse-inventory assistant whose agents have restricted network access, and the developer would like to learn beforehand whether the pods will come back up.

Sandboxes in self-hosted Claude Managed Agents on Kubernetes refuse to start if they can connect to an address that should be blocked. Before upgrading in `closed` or `gateway` egress mode, rehearse that startup check. Choose a running sandbox pod in which no session has run a command, then test every address and port that the mode checks, for example `1.1.1.1` on 53, 80, and 443:

```bash
kubectl -n cma exec <pod-name> -c worker -- nc -z -w 3 <address> <port> && echo reachable
```

The output `reachable` predicts a failed startup check. If `kubectl` reports only an exit code, the address is blocked. An error about the pod or about `nc` means that no test took place.